The Model Context Protocol (MCP) works through a two-sided approach. On one side, AI agents and chatbots like Claude create MCP Clients, which let them connect to applications. On the other side, applications such as Notion, Canva or Figma make their tools and data available through MCP Servers. Since MCP is open-source, anyone can build either an MCP Server or an MCP Client.